**Q: How do I make Claude call a tool instead of answering in text? Can I pick which tool?**

The Claude API's `tool_choice` parameter has two values that force tool use. The first requires at least one tool and leaves the selection to Claude:

```json
{"type": "any"}
```

The second requires one specific tool, identified by name:

```json
{"type": "tool", "name": "get_weather"}
```

Check your model before using either. Claude Fable 5 and Claude Opus 5 accept both values. Claude Fable 5.2 and 5.1, Claude Mythos 5.2 and 5.1, Claude Opus 5.6 and 5.5, and Claude Sonnet 5.6 and 5.5 return a 400 for them. On those models, use `{"type": "auto"}` and ask for the tool in the prompt.